**The terminal's name is almost right**

Kwame, a mobile developer, wanted a Claude Code option to match the terminal app he uses, so he entered `"iterm"` in his settings. Claude Code answered with this message:

```
"teammateMode" must be one of "auto", "tmux", "iterm2", "in-process"
```

Claude Code's `teammateMode` setting accepts only four values: `"auto"`, `"tmux"`, `"iterm2"` and `"in-process"`. Kwame's entry was missing the trailing `2`, so it was not on the list. The same message would apply to `"inprocess"` without its hyphen, or to the name of some other terminal program. The repair is to set `teammateMode` to one of the four strings exactly as written. In his case that means changing `"iterm"` to `"iterm2"`.